# Worked example: four messages to a deploy skill in Claude Code

This Claude Code skill is meant to be triggered by a person. Its `disable-model-invocation: true` field stops Claude from running it automatically, and `$ARGUMENTS` expands to whatever arguments accompany the invocation.

```yaml
---
name: deploy
description: Deploy the application to production
disable-model-invocation: true
---

Deploy $ARGUMENTS to production:

1. Run the test suite
2. Build the application
3. Push to the deployment target
4. Verify the deployment succeeded
```

**Message 1: `the deploy skill looks ready`.** The name has no slash, so the message grants no permission. If Claude tries to run the skill anyway, Claude Code blocks the call, because the message lacks `/deploy` as a separate word with no punctuation attached.

**Message 2: `/deploy staging`.** The name opens the message, so Claude Code runs the skill directly.

**Message 3: `go ahead and /deploy to staging`.** Here the name follows plain text and stands as its own word, free of punctuation. Nothing runs directly. The name serves as your permission for this one message: Claude can run the skill while responding, and it judges from your wording whether you asked for that.

Suppose Claude does run it. If the rendered content, meaning the skill text after substitution, matches the copy already in the conversation from message 2, Claude Code adds a short note that the skill is already loaded instead of a duplicate.

**Message 4: `/deploy api`.** The skill runs directly again. The argument has changed, so the rendered content differs from the earlier copy, and Claude Code appends the full content once more.